**`tokens_spent_so_far` in Anthropic's Python compaction example**

`tokens_spent_so_far` is a variable your own code maintains, not an API field. In a Python agent that compacts (summarizes or rewrites) its own history, it holds the usage of messages already removed from that history and nothing else. Subtracting it from `total` yields `remaining`, which carries a Claude API task budget forward. A task budget is the advisory token allowance for an agentic loop, in beta behind `task-budgets-2026-03-13`.

```python
# Tokens spent before compaction, tracked client-side
tokens_spent_so_far = 45000

output_config = {
    "effort": "high",
    "task_budget": {
        "type": "tokens",
        "total": 128000,
        "remaining": 128000 - tokens_spent_so_far,
    },
}
```